**Can a single `user` message carry results for calls from different turns?** *I thought each one should answer only the latest response.*

It can, and with async tools on the Claude Messages API it should. When your loop answers the calls in Claude's newest response, any late results that are ready travel in that same `user` message. A late result is the final result of a call that earlier received a running result.

Say Claude calls `list_packages` just as an earlier `run_tests` call completes. Both results go out together. Anthropic's Python tutorial lists the first results for the new calls ahead of the late ones:

```python
add_results([*first_results, *late_results])
```

The `add_results` helper writes that list into the history as `tool_result` blocks in one message.